A finance assistant at a small furniture retailer has been asked by her boss to find out what Claude can look up in the company's accounts. She would rather see the names of the actual tools than a general description.

The retailer keeps its books in Taokeh, accounting software for Malaysian small businesses, and the Taokeh connector links Claude to one Taokeh company. Its marketplace listing names its tools, which include these:

```
ap_aging
ar_aging
asset_register
balance_sheet
bank_reconciliation_report
bank_reconciliation_status
bank_review_queue
business_snapshot
cash_forecast
cash_position
channel_summary
counter_day
```

In use, she asks Claude questions about sales, cash, who owes the business money, stock, expenses, payroll, or the profit and loss for any period. According to Taokeh's listing, the figures come straight from the ledger. The connector has no tool that posts to the ledger.